Two near-identical files, `token_vm.py` and `token_functions.py`, have drifted apart in a car-auction listing writer that calls the Claude API from both an Azure VM and Azure Functions. One Python function can replace them as the source of Microsoft Entra tokens for Workload Identity Federation.

App Service, Functions and Container Apps supply their token endpoint in `IDENTITY_ENDPOINT`. VMs and VM Scale Sets use the Azure Instance Metadata Service (IMDS). The function branches on that variable:

```python
import os
import requests

AUDIENCE = "api://<APP_ID>"

def fetch_entra_token() -> str:
    if endpoint := os.environ.get("IDENTITY_ENDPOINT"):
        response = requests.get(
            endpoint,
            headers={"X-IDENTITY-HEADER": os.environ["IDENTITY_HEADER"]},
            params={"api-version": "2019-08-01", "resource": AUDIENCE},
            timeout=5,
        )
    else:
        response = requests.get(
            "http://169.254.169.254/metadata/identity/oauth2/token",
            headers={"Metadata": "true"},
            params={"api-version": "2018-02-01", "resource": AUDIENCE},
            timeout=5,
        )
    response.raise_for_status()
    return response.json()["access_token"]
```

`<APP_ID>` is the client ID of the audience app registration. On a resource with several user-assigned managed identities, add `client_id=<IDENTITY_CLIENT_ID>` to the params to select one. The function then goes to the Anthropic Python SDK as `identity_token_provider`.